# Getting Outlook drafts to sound like their sender

Drafts follow a person's usual formality and sentence length when Claude has a style guide, which it writes from a single read of recently sent mail. That read needs consent: a yes to Claude's question during setup, or a confirmed selection in Settings. Claude does not go through sent mail for the guide on any other occasion, though other tasks, like composing a reply, can still involve reading sent messages. The Settings control is "Learn my writing style", under Writing style in Claude for Outlook, available on Pro, Max, Team, and Enterprise plans and third-party platforms but not Free.